Go and Java programs can call Claude on an Amazon Bedrock (`bedrock-runtime`) global endpoint with credentials drawn from the default AWS credential provider chain, plus a `global.` model ID. Models numbered 4.6 or lower can return 400 errors under the latest SDK's default API version, `2026-10-21`, so the SDK for these examples stays pinned to an earlier major version. Go uses `bedrock.WithLoadDefaultConfig`, and Java uses `BedrockBackend.fromEnv()`:

```go
client := anthropic.NewClient(bedrock.WithLoadDefaultConfig(context.Background()))

message, _ := client.Messages.New(context.Background(), anthropic.MessageNewParams{
	Model:     "global.anthropic.claude-opus-4-6-v1",
	MaxTokens: 256,
	Messages: []anthropic.MessageParam{
		anthropic.NewUserMessage(anthropic.NewTextBlock("Hello, world")),
	},
})
```

```java
AnthropicClient client = AnthropicOkHttpClient.builder()
    .backend(BedrockBackend.fromEnv())
    .build();

var message = client.messages().create(
    MessageCreateParams.builder()
        .model("global.anthropic.claude-opus-4-6-v1")
        .maxTokens(256)
        .addUserMessage("Hello, world")
        .build());
```